**Q: We already keep our grading criteria in a rubric file. Can an `anthropic_beta_deployment` reference it, or does the rubric have to be written inline in the Terraform configuration?**

Either form works. The `rubric` of a `user_define_outcome` initial event, which says how to grade the outcome, is given as a file reference or as text. The file form uses a `file` object whose `file_id` is the ID of the rubric file:

```terraform
rubric = { file = { file_id = "<ID of the rubric file>" } }
```

The inline form uses a `text` object with a `content` string:

```terraform
rubric = { text = { content = "The report lists every order." } }
```

Inline `content` may be plain text or markdown, up to 262144 characters. Both forms belong to the Anthropic Terraform provider, which is in public beta.